**To slim down requests, I plan to shorten old tool results in place once my Claude agent has used them. The thinking blocks stay untouched, so that's safe, right?**

Leaving the thinking blocks alone isn't enough. In the Claude API, preserved thinking, meaning reasoning kept in the history from one turn to the next, ties each thinking block to the content that came before it. An old `tool_result` is part of that earlier content, so rewriting it changes what later blocks are tied to.

Treat the conversation history of a multi-turn agent as append-only. New questions, responses and tool results go on the end, and earlier messages stay exactly as they were. With the Python SDK, every change to the list should be an append:

```python
messages.append({"role": "user", "content": question})
messages.append({"role": "assistant", "content": response.content})
```